Rafael has just finished setting up Ruby tooling for Claude Code on his online shop's codebase, and he wonders whether he now has to learn special commands to make use of it.

With the Ruby LSP plugin enabled, Claude Code gains Ruby code intelligence automatically, and Rafael can ask for what he wants in ordinary language. The plugin's marketplace listing gives four sample requests:

- "go to the definition of this method"
- "what does this class do"
- "find all references to UserController"
- "rename the Invoice module across the project"

These cover jumping to a method's definition, explaining a class, locating every reference to a class, and renaming a module project-wide. The plugin integrates the Ruby Language Server, whose features include go-to-definition, find references and rename symbol.